**Limiting HubSpot access to fewer channels**

Suppose an admin wants Claude Tag to read HubSpot deals only in a sales team's channels. The time to check how to narrow the reach is before saving, since saving has an immediate and wide effect: every workspace and every channel gets the connector at that moment. This behavior applies to the first credential added for a service from the Claude's connectors tab, and that includes the HubSpot connector.